The LogMeIn Resolve connector for Claude can be combined with a user's other tools, so that data from the Resolve endpoint management platform is used alongside them in one request. Its Claude marketplace listing illustrates this with an example that involves Slack: "Check this device's alert history in Resolve, then post a summary to our incident channel in Slack."